Less thinking on follow-up questions came paired with a side effect in Anthropic's tests of Claude Fable 5.2 at `high` effort: the model was far less likely to point out errors in its own earlier replies. The cause was a two-sentence chat system prompt addition that tells the model a previous answer is done and that its thinking should go to the new message. These are the "treat that answer as done" lines from the Prompting Claude Opus 5.5 guide.